**Q: I'm an Owner on Claude Enterprise with the HIPAA configuration applied. If I leave the optional toggles off, members can't reach anything outside the BAA, can they?**

They can. The HIPAA configuration brings Claude Code (local mode) and Cowork (local mode) under your Business Associate Agreement (BAA), but some features that the BAA doesn't cover are available with no action from an Owner. The Claude Code extensions for VS Code and JetBrains are examples, and so are local MCP servers.

Leaving settings at their defaults therefore doesn't close the gap. Go through Anthropic's feature tables for Claude Code and Cowork, and tell members to keep protected health information (PHI) out of every feature marked both Available and Not covered.